Only 35% of startups and SMBs said AI coding agents saved them time on codebase navigation, compared with 53% of mid-market companies and 56% of enterprises. Code generation showed a similar gap, with the smallest companies at 40%, mid-market at 63% and enterprises at 62%. Startups and SMBs trailed both larger groups in each activity measured by the 2026 State of AI Agents Report, which Anthropic published.